**Troubleshooting Claude for Teachers accounts**

**"My individual account is a Teams plan, but I can't invite a colleague."**
This is expected. Verifying as an individual teacher moves your account onto the Claude for Teachers plan, a free Claude for Teams plan that carries educator-specific terms and a data processing agreement. Member invitations and management are turned off on it. So are billing and seat purchasing, roles and permissions, SSO (single sign-on) and domain capture, spend controls, usage credits, and premium seats. Anthropic's Support team takes questions about these.

**"I reached a usage limit. Would joining my district's organization raise it?"**
No. Members of a district Claude for Teachers organization have the same rolling five-hour and weekly limits as individual accounts. The limits are higher than on a standard free account and are enough for everyday classroom work such as lesson planning, quizzes and parent communication.

**"A connector or model isn't available in my district's organization."**
In a district organization, the district's admins decide which features, models and connectors teachers can use, so ask them.

**"Can my district see my chats?"**
In a district organization it can. The primary owner is able to turn on the Compliance API and use it to read or delete any member's chats, files and projects.

**"I can't find a way to add my students."**
Student accounts aren't part of Claude for Teachers, which is for educators only. A student over 18 who uses Claude is governed by Anthropic's Consumer Terms of Service, and the same terms apply to you when you use Claude outside your work as an educator.